**Q: Before MCP had a formal policy, did the old SSE transport or those `includeContext` options have a removal date?**

Neither had one when SEP-2596 was written (created 2026-04-17). At that time, the Model Context Protocol's Streamable HTTP backwards-compatibility guidance described the HTTP+SSE transport as "deprecated" and stated no removal date.

The `includeContext` values `"thisServer"` and `"allServers"` carried a different label. In `sampling/createMessage` and in `schema.ts` they were "soft-deprecated", with a note that they "may be removed in future spec releases."

SEP-2596 listed both cases as examples of ad hoc handling and retired the "soft-deprecated" term in favor of Deprecated. This describes the situation as of the SEP's writing; the current MCP specification and its changelog show where these features stand now.